Poll, push and webhook are the three delivery modes of MCP Events, a Beta Model Context Protocol extension, and they differ in their ordering guarantees. Poll (`events/poll`) and push (`events/stream`) both deliver events in order within a subscription. Webhook delivery (`events/subscribe`), where the server POSTs events to a callback URL, offers only best-effort ordering. For webhook events, the `timestamp` field of each occurrence is what establishes their order.